The `/standup` skill of Anthropic's Engineering plugin (knowledge-work-plugins repository) defines a Markdown output template headed "Standup — [Date]". It has three sections: Yesterday for completed items, Today for planned items, and Blockers for whatever is in the way.

```markdown
## Standup — [Date]

### Yesterday
- [Completed item with ticket reference if available]
- [Completed item]

### Today
- [Planned item with ticket reference]
- [Planned item]

### Blockers
- [Blocker with context and who can help]
```